Usage limits in Claude, Claude Code, and Claude Cowork stay the same whether or not a Max, Ultra, or Team subscriber has claimed credit for the Claude Platform. A subscriber hoping for more room in those products won't get it from this credit. Plan limits and the monthly API credits are kept apart, and the credits neither raise nor lower the limits.